**Two shapes of multiagent configuration in `anthropic_beta_agent`**

The Anthropic Terraform provider, which is in public beta, describes a Claude Managed Agents agent with the `anthropic_beta_agent` resource. Its `multiagent` attribute holds the orchestration configuration and offers two optional nested blocks, `coordinator` and `multiagent_20261001`. The first names agents, and the second switches capabilities on or off.

**`coordinator`: a list of agents.** The `agents` list names the agents that the coordinator may spawn as session threads, and it holds 1–20 entries. An entry takes one of three forms: an agent ID string, a versioned `{"type":"agent","id","version"}` reference, or `{"type":"self"}`, which allows recursive self-invocation. Once `self` and the string forms are resolved, every entry must point to a different agent, and `self` may appear at most once.

**`multiagent_20261001`: a set of switches.** This block has three optional settings.

| Setting | What it controls | Default |
|---|---|---|
| `advisor` | Whether the session's primary thread can consult an advisor model | Disabled |
| `subagents` | Whether the agent can spawn session threads | Enabled |
| `workflows` | Whether the agent can start workflow runs | Enabled |

The `advisor` and `subagents` settings are not booleans. Each is expressed by an optional nested block named `enabled` or `disabled`. The following fragment turns subagents off and leaves workflows on:

```terraform
multiagent = {
  multiagent_20261001 = {
    subagents = { disabled = {} }
    workflows = { enabled = {} }
  }
}
```

The defaults in the table do not return when a setting is deleted. Removing `advisor`, `subagents` or `workflows` from the configuration keeps whatever value the agent currently has.